**Q: If I list a Claude Tag Bundle's targets, I'll see absolutely everything it's attached to, oldest first, right?**

Neither part holds. List Bundle Targets, in the Claude platform's beta organization API, is this call:

```
GET /v1/organizations/claude_tag/bundles/{bundle_id}/targets
```

It gives you the Slack channels and Slack workspaces that the Bundle is attached to, sorted by `created_at` with the newest first. The list is also limited by ownership: it covers only channels and workspaces that your organization owns. When a Bundle is attached to anything else, no Bundle Target (the record of an attachment) exists for that attachment, so it does not appear in the results.